**Claude's citations feature and trust in PDF answers**

Citations is a Claude feature, usable with PDFs through Amazon Bedrock, that shows exactly where the information in an answer comes from within the documents supplied to Claude. It targets one of the biggest challenges of working with PDFs in Claude, which is trust. Without citations, a user who asks a question about a PDF often has to take it on faith that the AI interpreted the contents correctly. With citations, the answer points to the places in the document that its information was drawn from.